**Q: I'm writing my first CLAUDE.md and don't know what a good one looks like. Does Anthropic's claude-md-management plugin give any guidelines?**

It does. The claude-md-management plugin, in Anthropic's claude-plugins-official GitHub repository, includes a skill called claude-md-improver, and that skill's `templates.md` reference file lists four key principles for a CLAUDE.md file:

- **Concise**: the content is dense and human-readable, with one line per concept when possible.
- **Actionable**: commands should be copy-paste ready.
- **Project-specific**: the file documents patterns unique to the project, not generic advice.
- **Current**: all information should reflect the actual state of the codebase.

In practice, the test command you list should be one that can be pasted as written and that still matches the code, and a convention belongs in the file when it is particular to your project.